**Q: Windows fleet. I deployed Claude Desktop defaults to HKLM and per-group overrides to HKCU, but the overrides do nothing. Why?**

Claude Desktop on Windows ignores user policy (`HKCU`) whenever machine policy (`HKLM`) is present, so user-level values can't act as overrides. To vary configuration per user group, deliver every profile through user policy and keep `HKLM\SOFTWARE\Policies\Claude` empty. Alternatively, serve per-user configuration from a bootstrap server. If you take the user-policy route with an exported `.reg` file, open it before deploying and make sure that the registry path starts with `HKEY_CURRENT_USER`, not `HKEY_LOCAL_MACHINE`.